An expired token has two possible outcomes for someone who logged in from a terminal to a self-hosted Claude Managed Agents server. In the basic setup, the developer repeats the login, for example `./cma-server-admin login https://cma.example.com`. An administrator who would prefer that the `ant` CLI handle renewal edits the identity provider's issuer entry in the settings file and puts one more scope into its `login_scopes` list. That scope is `offline_access`.